**New to Cowork here. How do I get my review documents in front of Claude so it can build a skill for our managers, and where does the skill end up?**

Use a working folder. Drag the files into one folder on your machine, for example People/perf-cycle, and then give Claude access to that folder in the Claude desktop app. For a /manager-review skill in Claude Cowork, four documents belong there:

- your performance framework
- the rating definitions
- the review template
- the cycle instructions you send managers

Claude reads from the folder to build the skill, which is the reusable review process your managers will run. It writes the skill file back to the same folder, so look for the result next to your documents.